A project manager budgeting a trial has three participant numbers in front of him and needs the one that sites should actually recruit.

They come from the clinical-trial-protocol skill in Anthropic's life-sciences repository. Before running the sample size calculator, Claude is told to show a notice that the calculation is starting and that results will be saved to `waypoints/02_sample_size_calculation.json`. After a successful run, it is told to report three values: `n_per_arm`, the sample size per arm; `n_total`, the unadjusted total; and `adjusted_n_total`, the total adjusted for the expected dropout rate.

The manager's number is `adjusted_n_total`, which the message lists as the Final Enrollment Target. The message also states that the results will be incorporated into Section 9.2 (Sample Size Determination) of the protocol.